Compaction, on the Claude API, summarizes. Context editing, a separate beta feature (`context-management-2025-06-27`), does not: it prunes stale tool results and thinking blocks from the transcript, and whatever it clears is removed rather than replaced. A developer who expects a condensed version of old tool output to remain after context editing runs will not find one, since producing a summary is compaction's job.